**I keep tweaking my Claude Code plugin and honestly can't tell if my edits help or hurt. Someone mentioned `claude plugin eval`. Is that the kind of problem it's meant for?**

Yes, that is its stated purpose. The claude.com changelog entry for the command says it exists "so you can now tell whether a change made a plugin better or worse before you ship it." It does this by running the plugin's eval suite against Claude Code and returning scored, reproducible results as JSON and an HTML report. The timing matters in that description: the check is meant to happen ahead of release, while the change is still yours to keep or drop.